**Fallback state: what it holds and how widely to share it**

The fallback state, `BetaFallbackState`, belongs to the Claude SDKs' client-side refusal fallback middleware (beta). It stores the position of the fallback list entry that took over after a refusal, and each request sharing it begins at that entry. Create one per conversation, or one for any wider scope that should move together. In Python, you pass it with a `with` block:

```python
state = BetaFallbackState()
with state:
    ...  # beta Create a Message calls made here share the state
```